**Q: I write Claude Code plugins. How does a mod like agents-md get extra instruction files in front of the model? Does it build the prompt text itself?**

No, the engine builds the text. A plugin hooks the `prompt.context` event, which hands the hook the instruction files behind `claudeMd` in load order. Each entry has this shape:

```
{ path, kind, content, parent? }
```

The kinds are `managed`, `user`, `project`, `local` and `memory`. The hook answers with the list changed, which is how the built-in agents-md plugin adds `AGENTS.md` files. The Claude Code engine then renders `claudeMd` from the answered files with its own preamble and framing, and it announces the files by name.